Two developers of a library catalog assistant disagree about where a conversation summary belongs. One gives it a message to itself, and the other slips it into the top of the oldest surviving message.

Both requests are valid. With on-demand compaction on the Claude API (beta `compact-2026-09-04`), the signed `compaction` block must come first in the history, either as an `assistant` message of its own or as the first content block of the first kept message.

Tooling breaks the tie. `prefix_diff.py`, the script that compares captured requests for changes affecting preserved thinking, checks the kept turns only when the block stands as a separate message. In Python, that form is:

```python
messages = [{"role": "assistant", "content": [block]}] + kept_turns
```

With the merged form, the script leaves the kept turns unchecked, so a team that relies on it should choose the separate message.